**Two of our agent definitions reach MCP servers differently: one entry has `auth`, the other has `agent_token_header`. We're on self-hosted Claude Managed Agents. Is one just a newer spelling of the other?**

They do different jobs. Both make the server send an agent identity token, a short-lived JWT that names the agent, and both take an `audience` that names the receiver. The difference is what happens to the vault credential.

With `auth`, the token is sent in place of a vault credential:

```yaml
auth:
  type: agent_token
  audience: https://mcp-gateway.example.com
```

When the MCP server should receive the token and a vault credential together, replace `auth` with `agent_token_header`:

```yaml
agent_token_header:
  audience: https://mcp-gateway.example.com
```

Each block belongs inside an entry of `mcp_servers`, beside `type`, `name` and `url`. Pick `auth` for the token alone and `agent_token_header` for both.